**Help desk briefing: sign-ins, refused requests and records after Claude Code 2.1.340**

Claude Code 2.1.340 (December 8, 2026) changed what users may report and what admins can look up. This briefing pairs the two.

**A user says the gateway refuses their requests.** Ask whether the gateway has `managed.require_loaded_settings` in effect. The release added that setting, and it turns away requests from anyone whose Claude Code hasn't loaded the organization's settings. In that case the thing to resolve is why this person's Claude Code didn't load them.

**A user says Claude Code quit working when their login ran out.** For a Team or Enterprise login, this is the usual outcome after 2.1.340. The release changed Claude Code to usually stop on expiry, where it previously carried on with a saved Console sign-in. The `/login` command handles signing in.

**An admin asks where a request came from.** The gateway's audit events are the place to look. The release added each request's IP address and user agent to those events, and it added sign-ins too.

**An admin asks about Claude in a Slack channel.** Claude Tag is the feature for using Claude in Slack. For Enterprise plans, the release added a Compliance API record, with Slack IDs, that is created when Claude is first added to or used in a channel.